**Anthropic-schema client tools**

Anthropic-schema client tools are Claude API tools whose schema Anthropic publishes and trains Claude on. The group consists of the memory tool, the bash tool, the text editor tool, the computer use tool, and the browser use tool. Execution remains on your side: your application runs each call that Claude makes and returns the outcome in a `tool_result` block. That sets them apart from server tools, which Anthropic's infrastructure runs.